**Q: Our clinic usually names folders after the client. I assume I can do that for the communication logs in Anthropic's legal-clinic plugin too?**

No. The Claude for Law School Clinics plugin (`legal-clinic` in the anthropics/claude-for-legal repository) expects the folder name to match the case ID used elsewhere, such as in the intake record and the `case_id` in `deadlines.yaml`. The rule is one case, one folder. Each communication log lives at `client-comms/[case-id]/log.md`, in this layout:

```
client-comms/
├── _README.md
└── [case-id]/
    └── log.md
```

So before creating a folder, look up the ID the case already carries in intake and in `deadlines.yaml`, and use that same value as the folder name.